To get an image of the argument map Claude drew for a literature review, with its paper clusters and lines of disagreement, there is no need to ask Claude for anything further. Place the cursor over the inline map in the conversation, and the options for copying it as an image appear on hover.